**258 systems, about 170 million lines of code, one critical authentication flaw**

An assessment spanning 258 business-critical systems and approximately 170 million lines of code turned up a critical flaw in a public-facing platform, one that could have let an attacker bypass authentication controls. The fix was made before any evidence of exploitation was observed. According to Anthropic's October 2026 account, the company was Comcast, the global media and technology firm, and the model that identified the vulnerability was Claude Mythos Preview.